**The `name` field in `plugin.json`**

`name`, in a Claude plugin's `.claude-plugin/plugin.json` manifest, is the plugin's permanent identity. People install the plugin and refer to it by this value. Write it as lowercase words joined by hyphens, make it specific to your product, and never change it after release. For a different label, edit `displayName` instead. These two manifest lines show the pair:

```json
"name": "expense-reports",
"displayName": "Expense Reports"
```